An archivist at a shipping firm holds the ID of a file that Claude produced during a chat. She wants to learn what the file is called and how large it is before she pulls anything onto her disk.

The Claude Compliance API has an endpoint for this, titled "Get Claude-generated file metadata." It returns metadata for a file the assistant created via tool use:

```
GET /v1/compliance/apps/chats/generated-files/{claude_gen_file_id}
```

She replaces `{claude_gen_file_id}` with the ID she has. The response describes the file, with fields such as `filename` and `size_bytes`, though the size is given only when available. This request returns metadata only, so the file's bytes are not part of the answer. If she decides to keep a copy, she calls the sibling `/content` endpoint, which downloads them.